**`invalid_tool_input`, `file_not_found`, `output_file_too_large`: who returns which**

Each of these error codes of the Claude API code execution tool has a defined origin.

| Error code | Sub-tool | Meaning |
| --- | --- | --- |
| `invalid_tool_input` | all | Invalid parameters were given to the tool |
| `file_not_found` | text_editor | The file to view or edit doesn't exist |
| `output_file_too_large` | bash | Command output exceeded the maximum size |

The bash sub-tool is `bash_code_execution`, and the text editor sub-tool is `text_editor_code_execution`.